Two infrastructure engineers on different shifts both edited where a Claude Workspace's transcript copies go, within the same second. One of them received HTTP 409 and wondered whether his edit had taken effect.

It had not. The Claude API's beta Update Workspace endpoint, `POST /v1/organizations/workspaces/{workspace_id}`, returned `storage_changed_concurrently` in `error.details.error_code`. That code means another request changed this storage setting while his request was running, so his request left the setting as it is.

The fix has two steps. First he reads the Workspace to see the setting as it now stands after his colleague's request. Then, if he still wants his own change, he sends the request again. If the colleague's value is the one the team intended, he has nothing more to send.